A finance operations lead saw provider usage climb after a team started having Claude click through web forms. Some staff also reported clicks being refused, even though they weren't working in Auto mode. The company's third-party deployment of Claude Desktop had the built-in browser, controlled by `builtinBrowserEnabled`.

Claude Desktop v6.28899.2 (2026-11-19) accounted for both reports. Where Auto mode was available, each click and drag in the built-in browser now went to Auto mode's safety check, in every permission mode. The organization's provider ran each check, which added usage. A click was refused if the check gave no verdict.

Switching a session to another permission mode didn't skip the check, so the lead had to expect extra usage from click-heavy browser work.